**Are my searches through the Claude Academy connector logged or handled by anyone else?**

According to the Claude Academy connector's marketplace listing, its server logs never record search text or who you are. The listing does state one case in which another party is involved: where search ranks results by meaning, one of Anthropic's service providers also processes the search words. Both statements hold together. The connector's logs keep neither your search text nor your identity, yet the words Claude sends for a meaning-ranked search of Claude Academy, Anthropic's free learning site, are processed by a service provider of Anthropic as well.